A developer who has an existing skill on the Claude API and wants to upload a new version of it sends the skill's files in a POST request to that skill's versions path:

```
POST /v1/skills/{skill_id}/versions
```

Here `{skill_id}` stands for the unique identifier of the skill that receives the version. This operation is named Create Skill Version, and the Claude API reference lists it among its beta methods.